**I always assumed I had no say over what Claude Code keeps when it summarizes a long session. Am I stuck with whatever it decides?**

No. The summarizing you're describing is called compaction, and in Claude Code you can direct it so that the summaries hold on to the things that matter for your task. Treat it as a steering tool for long sessions, alongside plan mode for scoping work and the rewind menu for correcting course. If you want to learn the technique, the Claude Academy course Claude Code in Action covers directing compaction. That course is meant for developers who already use Claude Code for single prompts and know the basics of Git and the command line.